Picture a customer asking an insurer's Claude chatbot about the unique needs of electric vehicle coverage. Pointing to a source would help here, provided that the link fits the question. Anthropic suggests that a Claude support chatbot offer relevant links or sources in 80 percent of the interactions where extra information could benefit the customer. Teams follow both how often links appear and how well they match, under a metric named citation provision relevance.